# How Personal Data Enters Claude's Training Material

Claude is a large language model made by Anthropic. Models of this kind are "trained" on a wide range of content, including text, images and multimedia. Training lets the model learn the patterns and connections between words and content.

Anthropic does not go looking for information about particular people when it gathers this material. Some personal data still arrives incidentally, meaning as a by-product of collecting other content. Names, contact information, and details of someone's work or biography are typical examples.

Two points describe what happens to such data afterwards. The first concerns handling: Anthropic does not link incidentally collected personal data to a specific individual. The second concerns the model itself: it does not store text the way a database does, and once training has finished it neither accesses nor pulls from the original training data.

Together these points have a practical consequence for privacy rights requests, in which a person asks Anthropic to act on their personal data. Because the data is not tied to an individual and the trained model is not a store of the original text, there are limits on Anthropic's ability to identify which training information relates to the person making the request.

This account follows Anthropic's guidance for its consumer products, such as Claude Free, Pro and Max, including the use of Claude Code from accounts on those plans. Commercial products such as Claude for Work and the Anthropic API have separate guidance.